**Q: I've always treated `with_options()` as a patch: pass the one key you want changed and the rest stays. Does that hold for `open_telemetry` on the Anthropic Python client?**

It doesn't. `client.with_options()` gives you a copy of the client, and the `open_telemetry` value you pass (the SDK's OpenTelemetry configuration) replaces the existing one entirely. Nothing is merged, so a dict with a single key leaves out settings such as the tracer provider and content mode. Begin the override with `{**client.open_telemetry, ...}` to retain them:

```python
# Replaces everything: only conversation_id is in the new option
partial = client.with_options(open_telemetry={"conversation_id": "conv_42"})

# Keeps the existing settings and adds conversation_id
complete = client.with_options(
    open_telemetry={**client.open_telemetry, "conversation_id": "conv_42"}
)
```